At nine in the morning, the lead of a car-dealership sales assistant switches a workspace to the company's Amazon S3 bucket and tells colleagues that review is now fully in-house. The announcement may be up to two hours early.

The switch is to customer-owned storage under Enterprise Frontier Safeguards (EFS, in beta), which keeps the workspace's Sealed Safety Data in the customer's bucket. EFS needs Anthropic Human Review off, and the organization's own team then reviews the workspace's Safety Cases. Saving the bucket selection in the Claude Console turns the review off. In the Admin API, the request sets `inference_data_privacy.human_review` to type `disabled`.

If the change also turns off Anthropic Human Review, that can take up to 2 hours. Until then, Anthropic's review team might still review the workspace's data.